**Acceptance tests for role scoping and deny messages in Inference hooks**

Run these checks in a Claude Enterprise organization once Inference hooks are enforcing: **Enforce verdicts** on, and **Mode** set to **Allow the request** or **Block the request**. Use a prompt that your AI security server, which issues the allow or deny verdicts, is known to deny. The custom role "Analysts" is an example, and you assign it through **Manage roles**. Ana and Ben both hold it, but Ana is set to **Custom roles** and Ben to **User**.

**Test 1: exclusion.** With **Limit by role** on, pick Analysts under **Select roles to exclude**, a selector that lists only custom roles your organization created.
- Ana's interactive session isn't inspected.
- Ben is still inspected, since his excluded role has no effect.
- With **Check files** (beta) on, Ana's upload gets no file check and isn't subject to your size limit.

**Test 2: selection.** Remove Analysts and any other excluded role, because an organization uses one approach or the other. Set **Inspect** to **Only selected roles** and choose Analysts in the dialog box. The role selector under **Inspect** handles later changes.
- Ana is inspected and denied.
- Ben is not inspected.
- You are not inspected if you are set to **Owner** or **Primary owner**.

**Test 3: wording.** Have Ana trigger a deny under each setting of **Custom blocked prompt message**.

| Setting | After the server's `deny_reason` (when present) |
| --- | --- |
| Custom text, up to 500 characters | A blank line, then your text, such as where to request an exception |
| No custom text | A blank line, then the built-in default to contact administrators |
| Appended message off | Nothing |